**Get Compliance Role (Claude Compliance API)**

Get Compliance Role is the Claude Compliance API endpoint that retrieves a single role. It uses the GET method, and its path contains two placeholders. The first, `org_uuid`, identifies the organization, and the second, `role_id`, identifies the role to retrieve.

```
GET /v1/compliance/organizations/{org_uuid}/roles/{role_id}
```

Its path is the List Compliance Roles path, `/v1/compliance/organizations/{org_uuid}/roles`, with `/{role_id}` added at the end.